The Human Resources plugin for Claude Cowork streamlines people operations: recruiting, onboarding, performance reviews, compensation analysis and policy guidance. It ships with /performance-review and other people-ops skills that serve as a starting point. The plugin is optional for anyone building a custom /manager-review skill. Where an admin manages plugins and has not made it available yet, the step can be skipped, because the prompt that builds the skill works without it.